Hundreds of skills can be given to one agent without overwhelming its context window, according to Anthropic, because each Agent Skill is revealed in three tiers. First comes only the metadata from the YAML frontmatter, such as:

```
---
name: brand-style-guidelines
description: Anthropic's official brand colors and typography…
---
```

The whole SKILL.md file is read once Claude decides the skill is needed, and documentation in `references/` waits until it is called for. Anthropic calls this design, which also makes skills composable, progressive disclosure.